DSO, DIO and DPO (days sales outstanding, days inventory outstanding and days payable outstanding) are defined on a 365-day basis in the 3-statement-model skill's formula reference, part of Anthropic's anthropics/financial-services repository. The same block defines net working capital (NWC) from accounts receivable (AR), inventory and accounts payable (AP), along with its period change. COGS is cost of goods sold.

```
DSO = (AR / Revenue) × 365
DIO = (Inventory / COGS) × 365
DPO = (AP / COGS) × 365
Net Working Capital = AR + Inventory - AP
ΔWC = Current NWC - Prior NWC
```